Two kinds of demanding work map to two different settings on Claude Platform. Long-horizon agentic or coding jobs, the sort lasting more than 30 minutes and budgeted in millions of tokens, fit the extended-capability level named `xhigh`. An analysis that needs the deepest reasoning possible, with spending bounded by nothing except the output token limit, fits the level named `max`. These are values of the effort parameter. Most supported models offer them, though not all do, and per-model recommendations take priority where they differ.